**If I start Claude Code with `--agent`, my custom subagent's prompt gets added on top of the default system prompt, and `omitClaudeMd` keeps `CLAUDE.md` out. Correct?**

Both assumptions are off. When a whole session runs as a custom subagent through `--agent`, the subagent's system prompt fully replaces the default Claude Code system prompt, the same behavior you get from `--system-prompt`. The exception is an agent whose prompt is empty.

As for `CLAUDE.md` files and project memory, they continue to load through the normal message flow, even when the agent's definition sets `omitClaudeMd`.

One more thing changes if you use `-p`: a `-p` session run as a custom agent that has its own prompt also begins without the git status snapshot.